# How to Write Your First Policy Skill for Claude Code

A skill is a folder holding a `SKILL.md` file. Its frontmatter says when the skill triggers, and its body says what to do.

1. **Choose one topic.** Look for a single piece of knowledge that is enforced inconsistently today. A security standard, an API design convention or a brand rule all qualify.
2. **Draft it.** An engineer writes the skill from the policy owner's source of truth (the official written policy), with Claude's help.
3. **Place it.** Save the folder in the repo at `.claude/skills/<name>/` so that it ships with the code, or distribute it across the organization through a plugin.
4. **Test the trigger.** Ask Claude for the relevant task in several different ways and confirm that the skill loads every time.

This example is saved as `.claude/skills/secure-api-review/SKILL.md`:

```markdown
---
name: secure-api-review
description: Apply the API security standard. Use whenever creating or
  modifying an external-facing endpoint, reviewing API code, or
  generating an OpenAPI spec.
---
# Secure API review
When you create or change an API endpoint:
1. Authentication: every endpoint requires the gateway JWT;
   no anonymous routes outside /health.
2. Input validation: validate request bodies against the OpenAPI
   schema and reject unknown fields.
3. Audit: every state-changing endpoint emits an audit event with
   actor, action, entity and timestamp.
4. Data classification: fields tagged pii in the schema must never
   appear in logs or error messages.
Run scripts/check-endpoints.sh and include its output in your summary.
```

The lines between the `---` markers are the frontmatter, and the `description` field names the situations that call for the skill. For step 4, you could ask Claude to add an external-facing endpoint, then to review some API code, then to generate an OpenAPI spec, and check each time that `secure-api-review` loaded.